**Q: My MCP server returns a widget in a Code session, and the widget names the website it loads from. Why would Claude Desktop on 3P still refuse to load that content?**

Naming the site is only half of the requirement. When one of a Code session's own MCP servers returns a widget (an MCP App), Claude Desktop on third-party (3P) applies the egress allowlist, `allowedEgressHosts`, to that widget itself. The widget loads only from public websites that meet both tests: the widget names the site, and the list contains it.

A site that the widget names but the administrator hasn't listed doesn't load, and neither does a listed site that the widget doesn't name. Ask your administrator to add the site's host to `allowedEgressHosts`.